**Q: Which extra jobs does a whole-feed Compliance API ingest need so that slow-to-appear Security posture activities get picked up? Numbers, please.**

Add two re-reads of `GET /v1/compliance/activities`:

1. **On every run:** a look-back window of 4 hours, with `created_at.gte` computed in UTC at the start of the run.
2. **Once a day:** the same loop with a 15-day window. It also reads an activity that becomes queryable up to 14 days after its `created_at`, and it picks up what was missed if regular runs fail or stop for longer than 4 hours.

Both re-reads overlap earlier reads, so deduplicate on `id`. Record the start time of each daily re-read that completes, and delete a stored `id` only if you stored it more than 16 days before the latest recorded start.